Snapshot tests guard a newsletter editor's rewrite button: each test pins `seed`, and each request carries `user` and `metadata` tags plus a `prediction` draft. Pointed at Claude through the OpenAI SDK, the calls succeed, and the developer concludes that all the settings took hold.

Success proves nothing here, because Anthropic's OpenAI SDK compatibility layer ignores these fields without raising an error. The ignored sampling and probability fields are `seed`, `logit_bias`, `frequency_penalty`, `presence_penalty`, `logprobs` and `top_logprobs`. Also ignored are `prediction`, `metadata`, `store`, `user`, `service_tier`, `audio` and `modalities`. In the response, `logprobs` and `service_tier` are always empty. The editor's tests therefore can't lean on `seed` when the model is Claude, and any request tagging has to be recorded in the application's own code.